A shared skill on a Claude Enterprise plan can arrive already turned on, and a notice in claude.ai tells you when that has happened. Skills are directories of instructions, scripts, and resources that Claude loads for specific tasks, and shared ones aren't reviewed by Anthropic. If you don't want Claude to use the skill, open its page and turn off the switch at the top. When the page has no switch, turn the skill off from its menu.